**`ModelUsage`: required fields**

`ModelUsage` reports usage statistics for a single model and is returned in result messages of the Claude Agent SDK for TypeScript. Eight of its fields are required numbers, shown below without the optional ones. Treat `costUSD` with care, since it is an estimate computed on the client side.

```typescript
// Required fields of ModelUsage
{
  inputTokens: number;
  outputTokens: number;
  cacheReadInputTokens: number;
  cacheCreationInputTokens: number;
  webSearchRequests: number;
  costUSD: number;
  contextWindow: number;
  maxOutputTokens: number;
}
```